**Can I strip thinking blocks before returning tool results?**

*To keep payloads tidy, my loop forwards only the tool call from Claude's reply and discards everything else. I use extended thinking on the Claude API and nothing has ever errored, so I assume that's fine.*

The lack of errors is misleading. With extended thinking, which is the fixed budget you set through `budget_tokens`, a tool loop has to send the assistant turn back whole, and the thinking block has to come first in it. Once your code discards that block, the turn in progress no longer starts with one. The Claude API accepts such a request and serves it with thinking off, so the response carries no thinking block. Remove the filtering and return the complete turn.